**When does the real key get swapped in?**

*Claude Managed Agents, vault credential of type `environment_variable`. A CLI in the sandbox reads the variable. At what point is it the real secret, and for which requests?*

Never inside the sandbox. There, the variable holds an opaque placeholder. The real value replaces that placeholder at egress, meaning as the request leaves the sandbox, and only on requests to that credential's allowed hosts. Those hosts are set on the credential:

```json
"networking": {
  "type": "limited",
  "allowed_hosts": ["api.notion.com"]
}
```

With this setting, a request to `api.notion.com` gets the real secret and a request to any other host does not. The client must send the value verbatim, and substitution covers headers and body only, never the URL path.